Recruiters at Tomás's staffing firm have started asking Claude, from a browser side panel, to click through job boards and collect candidate listings. Tomás, the admin, assumed this would cost about as much as chatting. Usage climbed faster than that, and he can't find where the browser tool is controlled.

The recruiters are using Claude in Chrome. On Claude Enterprise, its side panel runs as a Claude Cowork session, so multi-step browsing tasks consume tokens like other Cowork agentic work. Cowork is a higher-intensity surface than chat, because multi-step execution generates significant intermediate token usage that end users may not see.

That link to Cowork also tells Tomás where to look: admins manage Claude in Chrome under Organization settings > Cowork. For reporting, Claude in Chrome appears as its own product in Analytics, the spend export, and the Analytics API.